**Picking up an earlier Claude Code conversation**

Returning to a conversation where it had stopped became possible in Claude Code on April 30, 2025, the day Claude also received a Todo list for staying organized and on track. The commands were `claude --continue` and `claude --resume`, both from version 0.2.93. One limit appeared two days later: when version 0.2.100 made db storage optional on May 2, 2025, both flags were disabled wherever db support was missing.